# Specification: a small admin command for Claude Managed Agents in Java

An operations team wants one command-line tool for housekeeping on Claude Managed Agents, the beta API under `client.beta()` in the Anthropic Java SDK. The tool deals with two kinds of object: environments, and the sessions that reference an environment by ID. Five subcommands are enough, and each maps to one SDK call.

| Subcommand | SDK call |
|---|---|
| `env-list` | `client.beta().environments().list()` |
| `env-show <id>` | `client.beta().environments().retrieve(id)` |
| `env-archive <id>` | `client.beta().environments().archive(id)` |
| `env-delete <id>` | `client.beta().environments().delete(id)` |
| `session-delete <id>` | `client.beta().sessions().delete(id)` |

**Read commands.** `env-list` serves an operator who wants to see which environments exist. `env-show` serves one who already has an ID and wants that single environment.

**Retirement commands.** The help text has to separate the two, because their conditions differ. Archiving turns the environment read-only, and the sessions that already exist on it continue. Deleting succeeds only if no session references the environment. Suggested wording for `env-delete` is "Removes an environment that no session references. If sessions still reference it, use env-archive."

**Session command.** `session-delete` goes through `sessions()`, not `environments()`, and expects a session ID. The two delete methods share a name, so the tool gives them distinct subcommands to keep an operator from passing one kind of ID to the other call.

```java
switch (command) {
    case "env-archive" -> client.beta().environments().archive(id);
    case "env-delete" -> client.beta().environments().delete(id);
    case "session-delete" -> client.beta().sessions().delete(id);
}
```